**Questions and answers: exam and bar preparation with the claude-for-legal law-student plugin**

*Does the plugin predict what will be on an exam?*

No. The exam-forecast skill of the law-student plugin, published in Anthropic's claude-for-legal repository, analyzes past exams from the same professor and produces a forecast. It uses the marker `[UNCERTAIN — framing]` to note that the forecast is a way to weight study time rather than a prediction.

*Where are forecasts saved?*

They go in the working directory under `law-student/`, at `exam-forecasts/[class]/forecast-[YYYY-MM-DD].md`. Forecasts are versioned, with a date in each filename and a folder for each class.

*And flashcards?*

Every subject has its own deck at `flashcards/[subject]/cards.md`, inside the same `law-student/` folder.

*If a flashcard has no marker, is it safe to memorize without checking?*

An unmarked card or rule statement is one the skill is confident in. Skills that generate content flag their confidence inline, and the plugin's README says the flags deserve more trust than their absence. It also says to check the source before an exam even when nothing is flagged.

*Why do the same subjects keep appearing in bar prep?*

That is by design. Bar prep reads the student's weak subjects from the profile at `~/.claude/plugins/config/claude-for-legal/law-student/CLAUDE.md`, targets them, and returns to them repeatedly.

*Which commands are involved?*

```
/law-student:exam-forecast [class]
/law-student:flashcards [subject]
/law-student:bar-prep-questions [subject]
```